**Thinking is `"disabled"` on this route. Old history trips Claude's "different conversation" 400. Add `drop_block`?**

Remove the invalid thinking blocks by hand instead. On the Claude API, the beta setting `thinking.block_binding.prefix_mismatch_behavior: "drop_block"` needs thinking type `"adaptive"`. Both `"disabled"` and `"between_tools"` count as thinking off, so adopting the setting means turning thinking on and adding output tokens that your route doesn't produce today. Manual removal is also the route wherever you can't send the setting at all.

Take out the block that the error names along with every later `thinking` and `redacted_thinking` block. With `role: "system"` messages or two consecutive same-role messages in the history, take out all of those blocks. Keep the rest, resend, and don't restore what you removed.